**400 mentioning `thinking` or `adaptive` through a gateway**

*Q: Claude Code, via our gateway, 400 complaining about `adaptive`. Fix?*

That error points to the model build behind your gateway, which doesn't accept the adaptive reasoning field Claude Code sends, `thinking: {"type": "adaptive"}`. The rejection is a `400` whose message names either the `thinking` field or the `adaptive` tag. Upgrading the upstream is the remedy.

Developers working on Opus 4.6 or Sonnet 4.6 have a client-side alternative to the upgrade:

```bash
export CLAUDE_CODE_DISABLE_ADAPTIVE_THINKING=1
```

For other models that receive the field, such as Claude Haiku 5.5 or Claude Fable 5, plan on upgrading the upstream.